# How to update Managed Agents union constructors in the Claude API Go SDK v2

Go SDK v2 uses Claude API version `2026-10-21` and turns required one-value fields into constants. A union is a struct that holds one of several variants, and the constructors for the beta unions change along with the fields. Work through three steps.

**1. Remove the `type_` argument from five constructors.** The functions remain, and only that argument goes:

- `BetaManagedAgentsEventParamsOfUserToolConfirmation`
- `BetaManagedAgentsEventParamsOfUserDefineOutcome`
- `BetaManagedAgentsDeploymentInitialEventParamsOfUserDefineOutcome`
- `BetaManagedAgentsMultiagentRosterEntryParamsOfBetaManagedAgentsAgents`
- `BetaManagedAgentsMultiagentRosterEntryParamsOfBetaManagedAgentsAdvisors`

In the latest Go SDK version, the last two names end in `Agent` and `Advisor`.

**2. Replace four deleted constructors.** These accepted nothing but the type, so v2 removes them:

- `BetaManagedAgentsEventParamsOfUserInterrupt`
- `BetaManagedAgentsMultiagentRosterEntryParamsOfBetaManagedAgentsMultiagentSelfs`
- `BetaManagedAgentsCredentialNetworkingParamsOfUnrestricted`
- `BetaOutputBehaviorParamOfCreateNew`

Build the union directly and point its field at the empty struct:

```go
anthropic.BetaManagedAgentsEventParamsUnion{
	OfUserInterrupt: &anthropic.BetaManagedAgentsUserInterruptEventParams{},
}
```

**3. Retype your own declarations and fix comparisons.** A variable, struct field, or function parameter declared with a removed enum type takes the field's new type from the `shared/constant` package, such as `constant.AgentMessage`. To obtain the value, call `constant.ValueOf[constant.AgentMessage]()`. A switch on a response event matches the string:

```go
// Before
switch event.Type {
case string(anthropic.BetaManagedAgentsAgentMessageEventTypeAgentMessage):
}

// After
switch event.Type {
case "agent.message":
}
```